**Troubleshooting: surprises after updating to Claude Code 2.1.318**

These entries cover behavior that changed in Claude Code 2.1.318 (November 4, 2026). Run `claude --version` to confirm which version is installed.

**The IDE extension did not install or update when I started Claude Code in my editor's terminal.**
This is intended. The release stopped Claude Code from installing or updating the extension when it is started in an IDE terminal. Run `/ide` from an outside terminal, or use your editor's extensions view.

**An old conversation lost the model's earlier thinking when I resumed it.**
Check where the conversation began. Version 2.1.288 had a fix that kept earlier thinking when resuming a conversation started on 2.1.286 or earlier. Version 2.1.318 removed that fix, so the thinking can now be dropped.

**A subagent stopped after a message was flagged.**
Look at the setting "Switch models when a message is flagged". When it is set to "Ask each time", subagents were changed to stop rather than switch models.

**`claude -p` prints a one-line warning about my sign-in.**
The release added this warning to text output. It goes to stderr and starts 10 days before a stored claude.ai sign-in ends. To see the end date, run:

```bash
claude auth status
```

The date appears there as `loginExpiresAt`. In `claude -p` JSON results, the same release added the date under a different name, `credential_expires_at`.